**Q: I read that outcomes in Claude Managed Agents raises success rates by 10 points on every task. Can I plan around that number?**

That overstates the claim. In its May 12, 2026 recap of Code w/ Claude SF, Anthropic reported that outcomes "lifted task success by up to 10 points on the hardest problems." Three qualifiers matter. The figure is an upper bound ("up to"), it applies to the hardest problems, and it comes from Anthropic's internal benchmarks. Outcomes is the Claude Managed Agents feature in which a developer defines a rubric and a separate grader sends the agent back to revise until the result meets the bar.